**Q: I maintain Claude integration samples in six languages. Is there a cheat sheet for enabling streaming on the SDK tool runner in each?**

The switch differs by SDK. The tool runner, which automates the tool-calling loop, is in beta everywhere.

| SDK | How to stream |
| --- | --- |
| Python | pass `stream=True` to `tool_runner` |
| TypeScript | pass `stream: true` to `toolRunner` |
| C# | call `runner.Streaming()` |
| Java | call `runner.streaming()` |
| Ruby | call `runner.each_streaming` |
| Go | build with `NewToolRunnerStreaming`, iterate `runner.AllStreaming(ctx)` |

Python and TypeScript use a parameter. C#, Java and Ruby call a method on the runner, and Go has its own constructor. If you add more languages later, note that PHP's tool runner does not currently stream and Rust has no tool runner.